**Do I need three separate webhook handlers for meetings, webinars and Video SDK sessions? I assumed the Zoom plugin's RTMS AI examples split them up.**

No, they use a single handler. The RTMS AI integration examples in the Zoom plugin (anthropics/knowledge-work-plugins) list the three start events in one array and check the incoming event name against it inside `rtms.onWebhookEvent` from the `@zoom/rtms` SDK:

```javascript
const RTMS_EVENTS = ["meeting.rtms_started", "webinar.rtms_started", "session.rtms_started"];

rtms.onWebhookEvent(({ event, payload }) => {
  if (!RTMS_EVENTS.includes(event)) return;
  // create the client, set callbacks, join
});
```

Any event outside that list makes the handler return immediately. The three listed events cover meetings, webinars and Video SDK sessions, and all of them run through the same client setup code.